**If I add a self-hosted environment to a Claude Tag channel rule in the middle of an incident, does the thread Claude is already working in move over? And what if somebody renames the channel?**

The running session stays where it is. A channel rule's environment applies only to new sessions in Slack channels whose names match the rule's pattern, and sessions already running keep the environment they started on. To try the change, start a new thread in a matching channel.

Renaming works the same way. Once a channel has a new name, its new sessions follow the rules that match that name. A channel renamed to `inc-1234` comes under an `inc-*` rule for new sessions, although a channel's own **Environment** setting still takes priority over any rule.